`user.interrupt` is among the events that a Claude Managed Agents session accepts at its session budget, the hard cap on list-price spend. When all threads are paused at that cap, however, the event is accepted without error and then ignored: it changes nothing and never appears in the event list. Continuing the work requires raising or removing the budget.